**Comparison: sample size assumptions for three endpoint types**

Section 9 (Statistical Considerations, about 600 lines) of a protocol drafted with Anthropic's clinical-trial-protocol skill is built on the results saved in `waypoints/02_sample_size_calculation.json`. The Step 4 subskill, `04-protocol-operations.md` in the anthropics/life-sciences repository, tells Claude to use exact values from that file in Section 9.2, Sample Size Determination. What Section 9.2 states depends on whether the primary endpoint is continuous (such as a mean change), binary (a proportion) or time-to-event.

| | Continuous | Binary | Time-to-event |
|---|---|---|---|
| Core assumptions | Expected mean difference between groups; common standard deviation | Control proportion P1; treatment proportion P2 | Median time in control group; median time in treatment group |
| Derived quantity | None listed | Absolute difference, P2 − P1 | Hazard ratio calculated from the medians |
| Test | Two-sample t-test, or ANCOVA adjusting for baseline | Chi-square or Fisher's exact test | Log-rank test |
| Result | N per arm and total N | N per arm and total N | Events required, N per arm, total enrollment target |

The continuous and binary templates have three settings in common: a two-sided alpha, typically 0.05; power, typically 80%; and a 1:1 allocation ratio unless another ratio is specified. Both also support their assumptions with similar trials. The mean difference cites 2-3 of them, as does P1, while the standard deviation and P2 cite similar trials without a stated count.

The time-to-event template is marked "if applicable." It adds two durations that the others lack, the accrual period and the follow-up period, each given in months like the medians.